In Claude Desktop 6.28899.2, released 2026-11-19, Claude could open a private-network site saved for the built-in browser without a prompt, yet ask once more before reading it or acting on it. Under the same configuration, "Allow for all tasks" was turned off for tools of a plugin's remote MCP server run by Claude Code. Both behaviors follow from an administrator setting the managed configuration key `mcpPersistentAlwaysAllowEnabled` to `false`.